A blank name, a name that spans several lines, and a name containing `sk-ant-` are all invalid for a Claude Tag Bundle credential. Those three limits apply to the `display_name` field, which every request that adds a credential must include in the beta Claude Tag API (Claude Enterprise organizations only).